Viktor, an attorney, types a statutory threshold from memory while setting up his AI review tool. It differs from the figure in a document he pasted earlier, and he hasn't noticed.

The cold-start-interview skill, the setup interview of the ai-governance-legal plugin in Anthropic's claude-for-legal repository, tells Claude to check such facts before writing them into the configuration, where they can be sanity-checked. This covers rule citations, statute numbers, case names, deadlines, thresholds, jurisdictions and registration numbers. If a statement conflicts with Claude's understanding or with something pasted, Claude surfaces it:

> "You said the threshold is X; my understanding is Y — can you confirm which goes in the profile? `[premise flagged — verify]`"

The skill's reason is that a wrong fact written into CLAUDE.md, the plugin's configuration file, propagates into every future output.